PR Steward, the Claude agent that pushes fixes to GitHub pull requests, skips pull requests opened by a bot unless three conditions hold: the repository is on github.com, it is set to **On**, and it lists that bot. Even when all three are met, PR Steward starts automatically on the bot's pull request only after a check fails. The agent is in public beta on Team and Enterprise plans.